# `gen_ai.input.messages` and its companion attributes

`gen_ai.input.messages` is the OpenTelemetry span attribute that records the messages sent in a Claude Messages API request. Two companions cover the rest of the exchange: `gen_ai.system_instructions` for the system prompt and `gen_ai.output.messages` for the response. All three sit on the `anthropic.messages.create` server span, which the Claude API emits for the request. The prompt and response appear there with the Full content mode (`content` in the Anthropic SDK). The default mode, Metadata only, doesn't include prompts or responses.